**How big is the gap between cherry-picked and averaged savings in a Claude cost search?**

It was four to five points in one measured program on a frontier-hard eval. A selection pass is a run used to pick the winning model and effort setting, while fresh runs repeat that winner afterward.

| Comparison | Cheapest selection pass | Fresh-run means |
|---|---|---|
| Same model's high effort setting | -50% | -46% |
| Old-model baseline | -48% | -43% |

The cheapest pass sits at the favorable end of the spread, so it overstates the saving. Report the right-hand column. These figures come from the eval harness's token ledger. Re-priced the way the Claude API bills cached tokens, the reductions run a few points smaller, about -40% on the baseline comparison.